**Q: How do I know which subagent wrote a given assistant message? TypeScript Agent SDK.**

Read `agent_id` on the `SDKAssistantMessage`, available in Agent SDK v0.3.292 or later. It identifies the subagent that produced the message and is absent on main-thread messages.

The value equals the `task_id` on that subagent's `task_started` event and its other task events, and it stays unchanged when the subagent is resumed. With nesting, where one subagent spawns another, a message from the nested subagent carries the nested subagent's ID, not the ID of the subagent that spawned it.

```typescript
function author(msg: SDKAssistantMessage) {
  return msg.agent_id ?? "main thread";
}
```